**Code review: a `str_replace` helper for Claude's text editor tool (Python)**

This helper was submitted for an application that gives Claude the text editor tool (`str_replace_based_edit_tool`). It runs when Claude sends the `str_replace` command, which swaps the text in `old_str` for the text in `new_str`.

```python
def apply_replace(tool_call):
    p = tool_call.input
    with open(p["path"]) as f:
        text = f.read()
    with open(p["path"], "w") as f:
        f.write(text.replace(p["old_str"], p["new_str"]))
    return "Successfully replaced text at exactly one location."
```

**Match count is never checked.** The return string claims a single replacement, yet the code rewrites every occurrence, and it reports success even when there are none. A replacement should match exactly one location, otherwise unrelated lines can be edited. Count first and proceed only when the count is 1:

```python
matches = text.count(p["old_str"])
if matches != 1:
    ...  # report the problem to Claude and leave the file alone
```

**The path is trusted as given.** This tool can reach the local filesystem, so `path` needs validation that prevents directory traversal, along with a permissions check before the write.

**No backup exists.** The original content is overwritten immediately. Save a copy before changing anything, and always do so for important files, so that a mistaken edit can be undone.

**Other inputs go unvalidated.** `old_str` and `new_str` are used without inspection. All inputs in the tool call should be validated to keep unintended changes out of the file.

**Failures are unhandled.** A missing file or a denied write raises an exception here. The helper should handle such errors gracefully.

Verdict: changes requested on all five points.